`rbac_group_id` is the RBAC group (team) to which a row is attributed in the legacy Claude Enterprise report `GET /v1/organizations/analytics/cost_report` (scope `read:analytics`). It is populated only when it is in `group_by[]`, and it uses the tagged `rbac_group_...` spelling, which round-trips as an `rbac_group_ids[]` filter value. Null marks the single unassigned row, for users in no group on that UTC day. A user in several groups contributes full usage to each group's row, so the rows overlap and their sum can exceed the organization total. Running the same query without `group_by[]` gives the true total.